**Q: In the beta Messages API browser toolset, how do I point at something without clicking, and how do I drag? Do both take the same kind of target?**

Those are `hover` and `left_click_drag`, and their targets differ. `hover` moves the cursor to a coordinate or an element without clicking. Its `target` is a `BetaBrowserClickTarget`, so either a viewport coordinate or an element reference from `read_page` or `find` works. `left_click_drag` presses at `from`, drags to `target` and releases, and both of those fields must be coordinate targets (`BetaBrowserCoordinateTarget`), measured in viewport pixels. Both tools accept an optional `tab_id`. A drag `input`:

```json
{
  "from": { "type": "coordinate", "x": 100, "y": 200 },
  "target": { "type": "coordinate", "x": 400, "y": 200 }
}
```